**Log walkthrough: the web fetch result that arrived one response late**

Reading request logs for a Claude API integration, you may find a server tool call with nothing after it. This trimmed response shows the pattern:

```json
{
  "stop_reason": "tool_use",
  "content": [
    {
      "type": "server_tool_use",
      "id": "srvtoolu_01HxbWnMRmbWyMfUtJKC45rA",
      "name": "web_fetch",
      "input": { "url": "https://example.com/article" }
    },
    {
      "type": "tool_use",
      "id": "toolu_01PjgRJLbXrXEMZwDNYLnBqk",
      "name": "run_command",
      "input": { "command": "uname -a" }
    }
  ]
}
```

**First block.** The `server_tool_use` type and the `srvtoolu_` ID prefix mark a tool that Anthropic runs. Ordinarily its result block follows within the same assistant turn, matched by `tool_use_id`, and you send no `tool_result` for it.

**Second block.** `run_command` is a client tool, executed by your code. Because both calls belong to one parallel group, the API skipped the fetch for now and returned immediately, with `"tool_use"` as the stop reason and not `"pause_turn"`.

**What is absent.** No field flags the fetch as deferred. The only evidence is a `server_tool_use` `id` lacking a matching result block in the response. An `mcp_tool_use` block from the MCP connector works the same way. Server calls whose results are already present in that response are finished and require nothing.

**The next response.** Once your `tool_result` for `run_command` arrives, the API attaches it to the still-open assistant turn, performs the fetch, and lets Claude proceed. Since Claude called `web_fetch` directly, the new `content` opens with a `web_fetch_tool_result` block whose `tool_use_id` is `srvtoolu_01HxbWnMRmbWyMfUtJKC45rA`. Newly generated content and a fresh `stop_reason` come with it.